**Is there a sanity check for my split before I start changing my Claude app?**

Yes, and it comes right after the baseline, which is the run of the unmodified app across the full eval set. Compare the mean score on train (the cases whose transcripts the analyzer reads to propose changes) with the mean score on test (the cases it never opens). The two means should agree within noise. If they don't, re-draw the split before round 1 of the hill-climb, the loop of changing the Claude-powered app and rerunning the eval. Do it at that point, because once the split is fixed for the loop it should not change.